**Where is my agent's ID? (Claude Managed Agents)**

Application code that starts sessions in Claude Managed Agents needs the IDs of the agent and of the environment, the reusable sandbox config. If those resources were written as files and synced with the `ant apply` command, the IDs are recorded in `claude-lock.json`. Copy the ones the application needs into its own config or environment variables once, so that the running app does not depend on the lockfile. Keep the lockfile anyway, because a later sync without it produces duplicate resources.